An audit lead at an Enterprise organization wants to write a recurring review procedure that pulls records of what staff did in Cowork and Claude Code. She hesitates to make a test-stage feature part of a standing process, so she checks whether it has left beta.

It has. Anthropic's claude.com changelog announced that "Compliance API session transcripts are now out of beta." The Compliance API session endpoints, which return transcripts of sessions, are now generally available for Cowork and Claude Code sessions. According to the changelog, the point of the change is that audit and governance teams can build on the endpoints as a stable part of their process. The entry is listed for the Enterprise account type and for Security and Legal departments. She can therefore base her procedure for Cowork and Claude Code sessions on these endpoints.